# The four enforcement levels in the claude-tag-plugins Code of Conduct, compared

The Code of Conduct of the GitHub repository anthropics/claude-tag-plugins contains Community Impact Guidelines, which community leaders follow when deciding the consequence for a violation. Each of the four levels pairs a kind of impact on the community with a consequence.

| Level | Community impact | Consequence |
|---|---|---|
| 1. Correction | Inappropriate language, or other behavior deemed unprofessional or unwelcome | A private, written warning that explains the violation and why the behavior was inappropriate |
| 2. Warning | A violation through a single incident or a series of actions | A warning, with no interaction with the people involved for a specified period |
| 3. Temporary Ban | A serious violation of community standards, including sustained inappropriate behavior | A ban on any interaction or public communication with the community for a specified period |
| 4. Permanent Ban | A pattern of violations, including sustained inappropriate behavior, harassment of an individual, or aggression toward or disparagement of classes of individuals | A permanent ban on any public interaction within the community |

At the Correction level, community leaders may also request a public apology.

Warning and Temporary Ban both bar contact with the people involved, and both count unsolicited interaction with those enforcing the Code as such contact. Under a Warning, the restriction covers community spaces and external channels like social media. Under a Temporary Ban, it covers public and private interaction alike, and it comes on top of the ban from the wider community.

The two middle levels also differ in what follows a breach. Violating the terms of a Warning may lead to a temporary or a permanent ban, while violating the terms of a Temporary Ban may lead to a permanent ban.